Visitors at a science museum kiosk type a question and watch Claude's reply appear progressively on the display. Now and then the text halts after two sentences and stays there, half finished, until someone resets the screen.

The kiosk streams from the Claude API, so it also has to handle streaming refusals. A refusal is the response that results when a safety classifier declines a request, and it can end the response partway through. With streaming, that means the refusal can come after text is already on screen.

Code that treats the first displayed words as proof of success misses this, and the HTTP status is still 200. The kiosk needs to watch for a `stop_reason` of `refusal`, discard the partial output by clearing it from the display, and show the explanation or its own message. It can then retry on another model.